When a technician needs a specific page of a service manual or source document, image included, or the text of a company SOP (standard operating procedure), Claude can read it directly. It can also run a search for service knowledge that spans the procedures, manuals and documents together. These abilities come from connecting Claude to the company's workspace through the Motherboard connector.